**Why did Claude give me a tool call instead of an answer?**

*I sent one question to the Claude Messages API with a weather tool defined, and I got back a request to run the tool. Doesn't one call give me one answer?*

Not when Claude calls a tool. The Messages API accepts a conversation and hands back Claude's next message, and sometimes that next message is a tool call. Reaching the answer then takes two requests. The first response tells you which tool Claude wants and with what input. Your code constructs the second request out of that first response, adding the tool's result, and Claude's reply to the second request holds the answer. Assembling that follow-up request is a job for your application.